Tax season is approaching, and a bookkeeping app that categorizes receipts with Claude expects several times its usual traffic. The founder has three questions: who raises the limits, who sends the bill, and whether the price is the same everywhere.

Because the app uses Claude Models on Google Cloud (Google managed), which Google operates as part of Agent Platform, the first two answers are Google Cloud. It manages the rate limits and quotas, and its "Quotas for Anthropic Claude models" page describes how to request a quota increase. It also issues the invoices, with prices listed on its Generative AI pricing page. The third answer is no: prices depend on the endpoint type, which is global, multi-region, or regional. On Claude 4.5 and later models, multi-region and regional endpoints cost 10 percent more than global ones.